**Q: If launch-your-agent fakes one of my connectors, will I be told? And is there a record of how to make it real?**

Yes to both. Anthropic's launch-your-agent skill for building on Claude Managed Agents has two mock styles, the outbox mock (would-be actions saved as JSON files) and the custom-tool mock (calls answered with stubbed results). Whichever one is used, the skill instructs Claude to tell the founder which mock it chose and why. Claude is also told to write the swap-to-real route into NEXT-DIRECTIONS, covering three things: which MCP server to use, which vault credential type it needs, and which gate to apply.